**Q: I'm new to the Claude for Manufacturing plugin. I assumed onboarding maps out where our machines sit on the floor. Is that where the layout comes from?**

No, onboarding doesn't write it. The floor layout is an optional section of the plant's config profile, headed `### Floor layout - <site>`, and it supports the morning report's floor view. Only the setup turn of the `daily-production-report` skill writes that section, and it does so after the person confirms each machine. The section follows the shape defined in the plugin's `shared/contracts/floor-layout.md` file. The `<site>` part of the heading names the site that the layout belongs to.